Jun has a plain Python function that assembles carefully worded instructions for reformatting reports. It lives in his Model Context Protocol (MCP) server's codebase, but connected applications have no way to ask for it, so colleagues copy its text into their own projects.

He should turn it into an MCP prompt, a set of user and assistant messages that clients can use. In a Python MCP server, a prompt is defined with the `@mcp.prompt` decorator applied to the prompt function. Clients can then request it at any time. The arguments a client provides, such as `{"doc_id": "plan.md"}`, reach the function as keyword arguments, and the function returns formatted messages ready for the AI model.